A system instruction appended partway through a Claude Messages API conversation takes the standard inference path and leaves nothing stored on the server after the response. It is part of the shape of the request, expressed as a `{"role": "system"}` item in `messages`, and for that reason it is described as a request-shape capability. Restrictions for Covered Models, a category in Anthropic's data handling terms, qualify its zero data retention eligibility. The name of the feature is mid-conversation system messages.